**Q: My understanding is that Anthropic's clinical-trial-protocol skill only calls a deviation "major" when a participant's safety is at stake. Have I got that right?**

No, the category is wider than safety. In the clinical-trial-protocol skill from the anthropics/healthcare repository, a protocol deviation (a departure from protocol procedures, inclusion/exclusion criteria, or good clinical practice) is major if it affects participant safety, rights or welfare. It is also major if it affects data integrity or study results.

The skill gives four examples of major deviations: enrolling an ineligible participant, administering the wrong dose, failing to obtain informed consent, and failing to report a serious adverse event (SAE). These criteria appear in Section 10.10 of the preliminary protocols that the skill drafts.